**I never configured `clear_thinking`. Why would the advisor cache miss?**

*Thinking is on, `caching` is set on my advisor tool, and I assumed every model keeps all thinking turns unless told otherwise.*

That depends on the model. With thinking on and no explicit `clear_thinking` (context editing) configuration, these models default to `keep: {type: "thinking_turns", value: 1}`:

- Opus models older than Claude Opus 4.5
- Sonnet models older than Claude Sonnet 4.6
- Haiku models up to and including Claude Haiku 4.5

In the Claude API's beta advisor tool, that default triggers advisor-side cache misses. All turns are kept by default on Opus models from Claude Opus 4.5 on, Sonnet models from Claude Sonnet 4.6 on, Claude Haiku 5.5, and Claude Fable and Claude Mythos models. Setting `keep: "all"` stabilizes the cache.